A paralegal at a food wholesaler has watched her supervising attorney clear every preliminary check on a letter to a supplier. She wants to know what happens next and where the finished files will be.

The demand-draft skill in the claude-for-legal litigation-legal plugin continues in a fixed order after its pre-draft gate. It picks a template: a seed doc if the plugin's `CLAUDE.md` provides one, otherwise a soft template for the demand type. Claude then drafts in chat and iterates until the user approves. After that it writes two files, the first using the docx skill:

```
~/.claude/plugins/config/claude-for-legal/litigation-legal/demand-letters/[slug]/draft-v[N].docx
~/.claude/plugins/config/claude-for-legal/litigation-legal/demand-letters/[slug]/checklist.md
```

The second file is the post-send checklist. Both sit in the demand's own folder, named by its slug, next to the intake file.